**Recording which Slack thread a session belongs to**

Whoever reads an agent's event stream needs to know which Slack conversation the answer belongs in. The Slack data analyst bot from the Claude Cookbook (April 8, 2026), written in Python, pairs each Slack thread with its own Claude Managed Agents session and writes the channel and thread timestamp onto that session. The place for these values is the `metadata` argument of `client.beta.sessions.create`, under the keys `slack_channel` and `slack_thread_ts`.

```python
session = client.beta.sessions.create(
    environment_id=ANALYST_ENV_ID,
    agent={
        "type": "agent",
        "id": os.environ["ANALYST_AGENT_ID"],
        "version": int(os.environ["ANALYST_AGENT_VERSION"]),
    },
    resources=resources,
    title="".join(c for c in question if c.isprintable())[:80],
    metadata={"slack_channel": channel, "slack_thread_ts": thread_ts},
)
```